An agent that migrates a company wiki reports progress in one line per step, so its developer picked a tiny output limit. The job involves hundreds of pages, and the recap written when the history is condensed has to hold renamed paths, skipped pages and open problems.

That limit is a constraint on the recap too. Under threshold compaction, the beta Messages API feature that summarizes older context when input tokens reach a trigger, `max_tokens` caps the compaction summary as well as the reply. The value should leave room for a long summary even when normal answers are short. Anthropic's examples use 16000, as in this Python SDK request:

```python
response = client.beta.messages.create(
    betas=["compact-2026-01-12"],
    model="claude-opus-5-6",
    max_tokens=16000,  # limits the summary too
    messages=messages,
    context_management={"edits": [{"type": "compact_20260112"}]},
)
```